**Three symptoms with one harmless explanation**

A 404 when requesting the newest eligibility list version, a 403 when marking a customer, and an empty status on that customer's user profile can all be normal for a platform offering Enterprise Frontier Safeguards (EFS) on Claude Platform. The explanation applies when customers apply to Anthropic directly, because the platform then handles neither the list nor marks, and the two errors need no fix. The status can remain blank pending Anthropic's approval. One check is still worthwhile: retrieve the profile with no beta whose name starts with `user-profiles-`. Seeing nothing after that, ask the customer about their application.